In the Haiku coding prompt that Anthropic supplies for the beta advisor tool, the completion bullet has the executor model (for example Claude Haiku 4.5) consult the stronger advisor model at the end of a task, but only after saving its work:

```text
- When you believe the task is complete. BEFORE this call, make your deliverable durable: write the file, save the result, commit the change. The advisor call takes time; if the session ends during it, a durable result persists and an unwritten one doesn't.
```

The prompt containing this bullet targets predominantly coding or write-task workloads.